**How do I confirm that a file generated in the Skills Cookbook really downloads and works?**

Follow the five-step test in `skills/CLAUDE.md`, the Skills Cookbook guide in anthropics/claude-cookbooks. Run the notebook cell that generates the file, then check the response for a `file_id`, the identifier that Skills return for a generated file. Download it with the `download_all_files()` helper from `file_utils.py`:

```python
from file_utils import extract_file_ids, download_all_files
file_ids = extract_file_ids(response)
```

Then verify that the file has appeared in the `outputs/` directory. The last step is to open it in its native app to validate it.